**Where are the manual fold controls for the iPhone Duo in Claude Code Desktop?**

*I'd like to fold the simulated Duo by hand, and sometimes to an odd angle rather than a preset. Where do I click?*

Look beside the rotate button in the iOS Simulator pane, which is in public beta in Claude Code Desktop on macOS. Three pose buttons sit there, and holding the pointer over one shows its name: **Closed**, **Half open**, or **Open**. Click one to fold the simulated iPhone Duo into that pose.

For an angle somewhere between the presets, move the pointer over the pose buttons so that a slider appears above them, then drag the slider. iPhone Duo testing requires Claude Desktop v4.29.0 or later and Xcode 27.1 or later.